**Stages of `/claude-api preserved-thinking-migration`, in order?**

Scope, Find, Measure, Fix, Report. This subcommand of the `claude-api` skill in Claude Code deals with code that edits the history ahead of `thinking` blocks:

1. **Scope** decides whether your integration is affected and sends three test requests.
2. **Find** compares consecutive requests from your own sessions and lists the edits.
3. **Measure** replays those sessions to see which conversations lose `thinking` blocks.
4. **Fix** replaces each edit, measuring again after every replacement.
5. **Report** summarizes causes, changes, and before-and-after counts.

The test requests and replays are billed Messages API requests, and the skill asks for approval before sending them.